**Which field points to the batch output?**

*Looking at a Message Batch object from the Claude API. Where's the link to my answers?*

Look at the `results_url` property. That is where the results of a Message Batch are available for download. On a freshly created batch it is `null`, and results are ready once `processing_status` reaches `ended`. The Console offers the download too, but only if your organization's permissions allow it.

Results can be large, so stream them instead of downloading everything at once. The Python SDK does this through the `results` method of the Message Batches API, which takes the batch `id`:

```python
import anthropic

client = anthropic.Anthropic()

for result in client.messages.batches.results("msgbatch_01HkcTjaV5uDC8jWR4ZsDV8d"):
    print(result.custom_id)
```